An embedded-firmware lead named Oleg keeps a 42,000-byte guide on memory handling for Claude Code and wants automated reviews to use it. He also listed one smaller guide twice for emphasis. The big guide isn't being applied.

Both guides are skills, included in the root `REVIEW.md` of Claude Code's Code Review through lines such as:

```markdown
@.claude/skills/memory-review/SKILL.md
```

An included `SKILL.md` must be 30,000 bytes or less, frontmatter included. It also counts toward the general include limits: eight different files, and under 150,000 bytes for `REVIEW.md` plus everything it includes. `REVIEW.md` can hold at most eight skill lines, and a repeated line counts again toward those eight.

Oleg trims the memory guide to 30,000 bytes or less and deletes the duplicate line. Skill files are included only when `REVIEW.md` is read from a protected branch.